**Does `/usage-credits` message my admins right away?**

*New here. I'm curious about `/usage-credits` in Claude Code, but I don't want to ping my organization's admins by accident. Does it send something the moment I type it?*

Not on version 2.1.211 or later. Claude Code 2.1.211, released on July 15, 2026, changed the `/usage-credits` command so that it asks for confirmation before it sends a request to organization admins. You get a chance to confirm first, and the request to your admins comes after that step. To be sure that your copy has this confirmation, run `claude --version` and check that it reports 2.1.211 or a newer version.